**I'm writing a thin client for Anthropic's organization webhooks. What's the complete set of calls it has to cover?**

There are six Admin API requests for managing endpoints, the URLs where Anthropic sends events about your organization:

| Task | Request |
| --- | --- |
| List | `GET /v1/organizations/webhooks` |
| Create | `POST /v1/organizations/webhooks` |
| Get one | `GET /v1/organizations/webhooks/{webhook_endpoint_id}` |
| Update | `POST /v1/organizations/webhooks/{webhook_endpoint_id}` |
| Delete | `DELETE /v1/organizations/webhooks/{webhook_endpoint_id}` |
| Replace the signing secret | `POST /v1/organizations/webhooks/{webhook_endpoint_id}/regenerate_signing_secret` |

Organization webhooks are in beta on the Claude API, so your client must attach `anthropic-beta: webhooks-2026-10-07` to all six, reads included. The SDK and the CLI add that header themselves. An Admin API key is allowed to make each of these requests.